**Q: What do we need in place before adding Claude to our PR reviews?**

There are prerequisites in the project and infrastructure on the repository. In the project, you need an updated `CLAUDE.md` file, which Claude's review reads, and defined subagents. Skills are needed if you want the review passes to enforce written policies.

For infrastructure, the repo needs the Claude integration installed. That is either the managed Code Review service, enabled by an Owner of your Claude organization, or the claude-code-action running in your own CI. You also need branch protection that requires a code owner's approval, since Claude's findings neither approve nor block a pull request on their own.